Claude Opus 5.6, set beside Claude Opus 5.5, writes more concisely and can read more on research tasks. It can also begin calling tools before stating a plan. Its time estimates usually take for granted that the model does the work, so a prompt should say so whenever people will be doing it. Prompts can steer these behaviors, which makes reviewing them a recommended part of migrating Messages API code to Claude Opus 5.6.